**Timeline: Claude Code cloud sessions from preview to credit expiry**

**Research preview.** The feature began as a research preview and was formerly known as Claude Code on the web.

**General availability.** In the Claude changelog, Anthropic announced that Claude Code cloud sessions were out of research preview and generally available. The announcement used the name Claude Code cloud sessions and identified Claude Code on the web as the former name.

**Credit offer at general availability.** Alongside that announcement, Anthropic offered existing Pro and Max subscribers a one-time credit for cloud sessions. The amount was set at $100 on Pro and $250 on Max. The credit is separate from usage limits, and terms apply.

**October 7, 2026: claim deadline.** An eligible subscriber has to claim the credit by this date. Two claim routes exist. One is the page at claude.ai/code/claim-credit, and the other is the `/claim-credit` command in the CLI, the command-line interface.

**November 4, 2026: expiry.** The credits expire on this date.

The last two entries apply in sequence. An existing Pro subscriber who claims with `/claim-credit` by October 7, 2026 gets $100 for cloud sessions, and that credit expires November 4, 2026. An existing Max subscriber who claims at claude.ai/code/claim-credit faces the same two dates, with a credit of $250.